Halfway through a statistics assignment, a graduate student named Tomás asks Claude about an R script in VS Code. Instead of an answer, the chat panel of the Claude Code VS Code extension shows this line:

```
Not logged in · Please run /login
```

When this message appears, a sign-in screen normally opens automatically, and Tomás only needs to sign in there.

Sometimes no screen opens. The remedy then is a window reload: he opens the Command Palette with `Cmd+Shift+P` on Mac or `Ctrl+Shift+P` on Windows and Linux, and runs **Developer: Reload Window**. Reloading is the step for the case where the message is visible but the sign-in screen is missing.